To influence how much Claude Opus 5.6, Claude Sonnet 5.6 or Claude Fable 5.2 thinks, a developer adjusts effort and leaves the actual amount to the model. This is adaptive thinking, which is always on for those three and is also supported by Claude Haiku 5.5. Setting a manual budget through `thinking.type` "enabled" and `budget_tokens` is the older approach named extended thinking. Claude Sonnet 4.6 and Claude Opus 4.6 treat it as deprecated, and models after them will not accept it.